Three scripts are open on a thread, and the user wants none of them to continue. Claude Managed Agents, in sessions with async tools (beta), has one event that handles this: it ends all open scripts on the threads that it reaches and closes their open calls too. That event is `user.interrupt`, and its effect is limited to the threads it reaches.